**Q: Some of our sandbox documents are stored twice, once as text and once as a PDF. My understanding is that mcp-server-fhir's two document tools each grab a different version. Is that so?**

That is right. In mcp-server-fhir, the FHIR server in Anthropic's `healthcare` plugin, a document with multiple renditions (versions of the same document in different formats) is handled differently by each tool. `get_document_content` picks the text rendition, which it decodes in-process and returns as text. `save_document_for_extraction` picks the binary rendition, writing it to a temp file and returning the path for the plugin's `doc-extract` skill. In your case, the first tool gives you the text version and the second saves the PDF.